**A customer's name inside otherwise fixed instructions**

A booking assistant sends Claude the same instructions and tool definitions on every call, pays full input price for them each time, and inserts the current customer's name into the system prompt. Two changes apply. The name moves down into the user turn, because per-request content sitting above the cache breakpoint prevents reuse of the cached prefix. The application then turns on the Claude API's prompt caching, beginning in automatic mode and leaving explicit breakpoints for later.